Mei, a data analyst, installed a mod for Claude Code from a marketplace. It has no visible effect, and scrolling through the whole conversation turns up no complaint. She can't tell whether it's broken or idle.

Her session is an ordinary interactive one that doesn't hot-reload a plugin directory, so Claude Code doesn't report the problem in the transcript. For such sessions, including one running a marketplace-installed mod, the line naming the mod goes to the debug log. Mei gets that log by starting the session with the debug flag:

```bash
claude --debug
```

In the log she searches for the mod's name. Claude Code writes such a line in cases like a code error that stops the mod from loading, a skipped hook, or a refusal by another mod. The transcript gets a dim line only in sessions that hot-reload a plugin directory, such as one started with `--plugin-dir`.